**My MCP server already validates URIs and cleans up file paths. Does the spec say anything about who should be allowed to read which resource?**

It does, as recommendations. The Model Context Protocol (MCP) specification version 2026-07-28 says that access controls SHOULD be implemented for sensitive resources, and that resource permissions SHOULD be checked before operations are carried out. So if some of your resources are sensitive, put access controls on them, and verify permissions before acting on a request rather than afterward.

These two items sit one level below the MUST requirements. The mandatory ones are validating every resource URI, properly encoding binary data, and sanitizing file paths against directory traversal when serving `file://` resources.